**Q: I assumed onboarding emails and lead nurture emails would perform about the same. Does the email-sequence skill in Anthropic's Marketing plugin treat them that way?**

No, except on unsubscribes. The `email-sequence` skill sets much higher expectations for onboarding sequences: a 50-70% open rate, a 10-20% click-through rate and a 15-30% conversion rate. Lead nurture sequences get 20-30% for opens, 3-7% for click-through and 2-5% for conversion. Only the unsubscribe rate matches, at under 0.5% for both types. These figures are the skill's expected benchmarks for setting targets, and it tells Claude to adjust them for industry and audience when the user has supplied that context.